**On Windows, I copied a file path from Explorer into my CLAUDE.md as an import, and Claude Code doesn't seem to see the file. Why?**

Look at the slashes. CLAUDE.md, the instruction file Claude Code reads each session, imports other files with `@` followed by a path, and on Windows that path has to use forward slashes between folders. If the folders are separated by backslashes, the file isn't loaded. Write it this way:

```text
@C:/Users/me/docs/api-conventions.md
```

A version like `@C:\Users\me\docs\api-conventions.md` won't load. After pasting a Windows path into an import, change every folder separator from `\` to `/`.